Helen tests firmware and often leaves her desk for the lab while Claude Code works. Some of its dialogs run against a time limit, and on lab days she wants a longer one without editing her saved configuration.

The deadline in question belongs to the dialogs that Claude Code's `dialogExpiry` setting covers. The environment variable `CLAUDE_CODE_USER_DIALOG_TIMEOUT_MS` sets that deadline in milliseconds and overrides the setting. For 30 minutes in the current terminal session, she runs:

```bash
export CLAUDE_CODE_USER_DIALOG_TIMEOUT_MS=1800000
claude
```

If she wants no deadline at all, `0` or any negative value disables it. Committing the variable to the firmware repository's configuration would not work, because Claude Code ignores it in project and local settings.